A student building his first automated code reviewer wants a quick test, and the fastest route looks like pasting his Anthropic key straight into the workflow file and pushing it.

The README of the Claude Code Base Action (`anthropics/claude-code-base-action`) warns against exactly that: "Never commit API keys directly to your repository! Always use GitHub Actions secrets." A key written into the file is exposed. A GitHub Actions secret is a value stored in the repository's settings that the workflow refers to by name. The README contrasts the two forms:

```yaml
# ❌ WRONG - Exposes your API key
anthropic_api_key: "sk-ant-..."
```

```yaml
# ✅ CORRECT - Uses GitHub secrets
anthropic_api_key: ${{ secrets.ANTHROPIC_API_KEY }}
```

The student saves the key as a secret called `ANTHROPIC_API_KEY` and commits only the second line.